Reliable instruction following, parallel tool-calling and consistent tool reliability were the three model capabilities that made the move from simple tools to complex product creation clear, according to Marcus Lowe. The bar was high because his company's users are non-technical, so its agent had to fix its own errors over long building sessions, manage complex workflows dependably and keep quality up from start to finish. Lowe is co-founder of Anything, the app-building startup featured in an Anthropic customer case study.